An eval health checklist for Phase 1 (`audit.md`), instructions on the grid, instrumentation and plotting for Phase 2 (`sweep.md`), and details for sweeping tau2-bench (`tau2-bench.md`) are the three files in one `references/` folder. A `SKILL.md` beside that folder acts as the entrypoint and sends Claude Code to the right phase. Together they make up the skill for the "Picking the Right Model" workshop at Code with Claude, found at `.claude/skills/eval-audit-and-sweep/` and named `eval-audit-and-sweep`.